An editor on a bank's research desk is planning the page flow of a first report on a medical device maker. She needs to know how much room the discussion of the company's market and rivals should get, and how it divides up. In Anthropic's anthropics/financial-services GitHub repository, the initiating-coverage skill's equity research report template assigns pages 26-31 to an Industry Overview with four parts.

Industry Definition & Market Size comes first and describes the industry's scope, size and growth. Competitive Landscape then compares the company with its competitors. Total Addressable Market sizes the market and the company's opportunity within it. Industry Dynamics closes with a Porter's Five Forces analysis of competitive pressures and a list of key trends. Valuation Analysis follows on pages 32-34.